A knitting-pattern assistant built on Claude has a simple rule in its tuning notes: keep an edit if two more eval cases pass than before. The developer chose "two" by feel and has no idea how many cases change result on their own.

Eval hill-climbing supplies that figure at no extra cost whenever a no-change control is run, meaning the unchanged app scored again alongside a candidate. The control re-run estimates the same-environment flip rate: how often cases switch outcome with nothing altered. That variation is a noise floor, and the keep gate, the threshold a change must clear to stay, should not sit inside it. If unchanged code flips more than two cases, the knitting rule keeps or reverts edits largely by chance. More reps per prompt or more cases lower the floor.